# Worked example: ordering a conversion table in `/review-commerce-agent`

Suppose a developer runs `/review-commerce-agent`, from the commerce-builder Claude Code plugin (anthropics/commerce-agents), on a shopping chatbot, giving the path to its code and saying that cost prompted the review. Those two items are what the command's argument asks for. Steps 1 to 3 will map the agent, write the decision record and produce the conversion table.

**The map.** Of the ten rows (Loop, Rules, Tools, Request, Content, Writes, Figures, UI, Sessions, Evals), four stand out in this hypothetical agent. A router sits in front of the conversation. System text is rebuilt on every request and turn two's usage shows no cache reads. Order facts are stated without a read. No eval suite exists.

**The order.** The command's rule places these rows as follows:

1. **Evals** goes first when it applies, since it measures the rest. The commerce-agents reference uses constructed state, one turn, code graders and a replay gate, in place of no suite or whole-conversation cases (commerce-evals skill, `/author-commerce-evals`).
2. **Request** comes early, because it is config and assembly code and shows in the next turn's usage. The reference builds static text and tools once per process, adds a context message per turn, keeps history append-only and sets three cache marks. The relevant code is `commerce_common/prompt_assembly.py`, `build_dynamic_context` in the role's `prompt.py`, and the byte test in `tests/test_role_registries.py`; the skill is commerce-prompt-caching.
3. **Figures** falls in between. A prompt rule ties each figure, term or order fact to a tool result in the same conversation, and eval cases grade it.
4. **Loop** is last, being the largest.

Rows that already match the reference are listed and marked as matching. The command then stops and asks which rows to convert. A review alone ends here; Step 4 converts whatever the developer selects.